**Briefing for policy owners: what you control in a Claude moderation system**

Policy staff shape a Claude-based moderation system without writing API code. Four things are theirs to influence.

**The requirements.** Claude must interpret the application's moderation requirements correctly, and the first engineering step is a prompt that sets them out. In Anthropic's basic Python example, `moderate_message`, the prompt asks Claude whether a message warrants moderation given a list of unsafe categories. That list is defined by the team that builds the system.

**The scale.** A second example, `assess_risk_level`, replaces yes-or-no with four levels that are written into the prompt:

```text
Assign a risk level based on your confidence that the user's message should be moderated
based on the defined unsafe categories:

0 - No risk
1 - Low risk
2 - Medium risk
3 - High risk
```

The wording matters when you read scores. The number expresses confidence that the message should be moderated under the categories supplied.

**The response to each level.** Several levels let the system treat content differently by severity, and this is how a team adjusts how aggressive its moderation is. One arrangement blocks high-risk queries automatically and flags for human review those users who accumulate many medium-risk queries. A gaming forum that wants a lighter or firmer hand changes which action attaches to which level.

**The evidence.** Ask engineers for accuracy results before approving a prompt. Because content moderation is a classification problem, the techniques in the Claude Cookbook's classification recipe apply directly to determining how accurate the system is.